**Giving an agent a function of your own to call**

A developer who wants the model to call their own Python code must supply a name for the model to see, guidance on when the function is useful, and a list of its inputs. Plain Python types are enough for the inputs, because a dict such as `{"arg_name": str, "count": int}` is auto-converted. The Claude Agent SDK for Python collects all three through the `tool` decorator, placed above an async function.

```python
from claude_agent_sdk import tool

@tool("tool_name", "When to use this tool...", {"arg_name": str, "count": int})
async def my_tool(args: dict) -> dict:
    return {"content": [{"type": "text", "text": "result here"}]}
```